Out of habit from other chat tools, a technical writer named Olu typed `/new` in Claude Code. The command menu highlighted `/clear`, and he stopped, suspecting a glitch because the two words share almost no letters.

Nothing was wrong. An alias is a second name for the same command, and `/new` is an alias of `/clear`. In Claude Code v2.1.236 or later, the `/` menu highlights the top suggestion when the typed letters match either a command's name or its alias. Typing this:

```
/new
```

therefore highlights `/clear` through that alias.

Olu can keep using the word he remembers. He should read the highlighted entry first, since pressing `Enter` runs the highlighted suggestion, which here is `/clear`.